**The recommended way to log in to the MCP Registry from GitHub Actions**

Among the authentication options for publishing an MCP server from a GitHub Actions workflow, OpenID Connect (OIDC) is the recommended one. In the job's `permissions` block, set `id-token: write`, since OIDC login depends on it, alongside `contents: read`. After the `mcp-publisher` tool has been downloaded and verified, the login step for the MCP Registry, which remains in preview, is a single command:

```bash
./mcp-publisher login github-oidc
```